So that counsel can review and send outside counsel check-ins on Monday morning, a ready draft for each matter can be waiting in the Gmail Drafts folder, its `to`, `from`, `subject` and `body` already populated. This depends on an authenticated Gmail draft-creation MCP integration. Without one, or if it fails, only markdown drafts are produced and the user is informed of the fallback. These are the Gmail instructions given to Claude by the `/oc-status` skill of litigation-legal, a plugin in Anthropic's claude-for-legal GitHub repository.